**I've built an `.mcpb` file. Where do I host it, and how do I point the MCP Registry at it?**

Attach it to a GitHub or GitLab release, since those are the hosts the MCP Registry (in preview) currently supports for MCPB artifacts. Then add a package to `server.json` with `"registryType": "mcpb"` and the download URL as `identifier`:

```json
{
  "registryType": "mcpb",
  "identifier": "https://github.com/username/image-processor-mcp/releases/download/v1.0.0/image-processor.mcpb",
  "fileSha256": "fe333e598595000ae021bd27117db32ec69af6987f507ba7a63c90638ff633ce",
  "transport": {
    "type": "stdio"
  }
}
```

The URL must contain the string "mcp", and `fileSha256` must hold your own artifact's SHA-256 hash.